Removal, in the Bundle repositories part of the Claude Tag API (beta, Claude Enterprise only), is an update that sends a list without the unwanted GitHub repository. An empty list removes all entries of that list. Check first for access that the removal leaves, such as through another Claude Tag Bundle. This Python SDK call drops `acme/api` from a write access list that held it alongside `acme-labs/*`:

```python
client = anthropic.Anthropic()

result = client.beta.organization.claude_tag.bundles.repositories.update(
    "capp_011CZkZjLP1cWxj5EtMmdgbq",
    repositories=["acme-labs/*"],
)
```